**Where do experienced folks look first when Idira Secure Workload Access auth to the Claude API breaks? I keep digging through my pod logs.**

Open the **Authentication events** tab in the Claude Console. With Workload Identity Federation, your workload trades its JWT-SVID (the short-lived token from Idira Secure Workload Access that carries its SPIFFE ID) for an Anthropic access token, and that tab lists those exchanges.

It helps in three ways. You can see whether an exchange happened. After a `401` `authentication_error`, you can read the reason, such as `jwt_issuer_mismatch` or `match_subject_prefix`, and apply the matching fix. After a test call, you can read the JWT-SVID's claims there too.

A problem such as a missing token file is different: it is an SDK-side failure that happens before the exchange.